A developer-experience lead at a logistics firm has noticed that engineers read the short hints Claude Code shows beside its spinner while it works. He would like the company's own reminders, such as where the style guide lives, to appear among them. The setting for this is `spinnerTipsOverride`, which Claude Code 2.1.247 extended with three additions.

The first is a structured entry shape:

```
{id, text, cooldownSessions, priority}
```

The other two are `tipsFile` and `label`. Together they let an organization rotate its own tips alongside the built-in ones, so his reminders can share the spinner with the tips that ship in Claude Code. Each of his entries carries the four fields `id`, `text`, `cooldownSessions` and `priority`.